**Worked example: turning tool arguments into `Mcp-Param-{Name}` headers**

SEP-2243 (created 2026-02-04, Final status, kept as a historical record beside the authoritative current specification) describes how a Model Context Protocol (MCP) client on the Streamable HTTP transport mirrors tool arguments into headers. A property annotated with `"x-mcp-header": "Region"` is sent as `Mcp-Param-Region`. The prefix is always added, which is why a name like `"Method"` is permitted: it becomes `Mcp-Param-Method` and never `Mcp-Method`.

Start with the argument `"us-west1"`. It is plain ASCII, so it is written without encoding. Spaces in the middle change nothing, as `"us west 1"` shows.

```http
Mcp-Param-Region: us-west1
Mcp-Param-Region: us west 1
```

Now move the space to an edge. The values `" us-west1"`, `"us-west1 "` and `" us-west1 "` are each Base64-encoded and placed inside the wrapper `=?base64?{value}?=`, in this order:

```http
Mcp-Param-Region: =?base64?IHVzLXdlc3Qx?=
Mcp-Param-Region: =?base64?dXMtd2VzdDEg?=
Mcp-Param-Region: =?base64?IHVzLXdlc3QxIA==?=
```

The wrapper also applies to non-ASCII text, newlines, carriage returns and a leading tab. Here are `"日本語"`, `"line1\nline2"` and `"\tindented"`:

```http
Mcp-Param-Text: =?base64?5pel5pys6Kqe?=
Mcp-Param-Text: =?base64?bGluZTEKbGluZTI=?=
Mcp-Param-Text: =?base64?CWluZGVudGVk?=
```

Arguments that are not strings stay readable. The booleans `true` and `false`, the integer `42` and the floating-point number `3.14159` are written as plain text:

```http
Mcp-Param-Flag: true
Mcp-Param-Flag: false
Mcp-Param-Count: 42
Mcp-Param-Value: 3.14159
```

The last case is the empty string `""`. The client still sends the header, with nothing after the colon: `Mcp-Param-Name: `.